**With Enrichley in Claude, I only pay when it actually confirms someone's email, right?**

For the Email Finder feature, yes: Enrichley says that it charges only for verified emails. Email Finder finds work emails and verifies them, including on catch-all domains. It pairs with People Search, the Enrichley feature that finds decision-makers at your target companies, so one step identifies the people and the next supplies their addresses. The verified-only rule is stated for Email Finder specifically. People Search can involve paid runs of its own, for which you review the quantity and maximum credits and confirm first, and standalone single-email validation costs 1 credit per check.